Claude Consumption Units are how usage of Claude Models on Google Cloud (Anthropic managed) gets from Anthropic to Google Cloud. Anthropic does the metering, then reports the result to Google Cloud in these units, and a single unit equals $0.01 USD. At that value, 500 units come to $5. Developers who want to inspect the figures can open the **Usage** and **Cost** pages in the Claude Console or query the Usage and Cost Analytics API, which is in beta.